# Troubleshooting: surprises after upgrading the Anthropic Python SDK

**New spans appear in the app's traces.** Version 1.14.0 (2026-10-14) added native support for OpenTelemetry tracing. If the app registers a global tracer provider, the SDK creates spans with it after the upgrade, and they are exported with the app's other traces. Requests also receive trace context headers from the global propagator. To turn this off, pass `open_telemetry=False` to the client or set an environment variable:

```bash
export ANTHROPIC_OPEN_TELEMETRY=false
```

**Paging through beta files fails on `has_more` or `after_id=`.** Version 1.2.0 (2026-08-27) changed the result of `client.beta.files.list()` from `SyncPage` or `AsyncPage` to `SyncPageCursor[BetaFileMetadata]` or `AsyncPageCursor[BetaFileMetadata]`. A page has `data` and `next_page` in place of `data`, `has_more`, `first_id` and `last_id`. Paginate with `page=` and `ids=` instead of `before_id=` and `after_id=`. Code that iterates the result for auto-pagination needs no change.

**`BetaSkill` no longer describes a container skill reference.** The same 1.2.0 release renamed that Beta Messages type, with its `skill_id`, `type` and `version` fields, to `BetaContainerSkill`. `BetaSkill` then named the object returned by `client.beta.skills.create()`, `retrieve()` and `list()`, replacing `SkillCreateResponse`, `SkillRetrieveResponse` and `SkillListResponse`. References to `Version*Response` types should become `BetaSkillVersion` or `BetaDeletedSkillVersion`. Leave `BetaSkillParams` alone, since the request-side type was not renamed.

**`relationship` is missing from a beta user profile.** Version 1.3.0 (2026-09-01) removed it in favor of `access_type` and added `external_user_onboarded_at`.

**Other user profile fields or parameters are missing.** The installed version may be too old. The `user-profiles-2026-09-04` beta value and `external_user_details` arrived in 1.5.0 (2026-09-10). The `workspace_id` parameter on user profiles methods arrived in 1.6.0 (2026-09-15).